Every linked organization in a Claude Enterprise tenant, claude.ai and Claude Console alike, inherits Compliance API enablement from its parent organization, since enablement is done at the parent level and cascades down. The usual route is the claude.ai API settings page, used by the primary owner. A different route applies in one case, with a parent organization owner using the API keys page of admin.claude.com instead. That case is a parent organization enrolled in Centralized Management.